# Choosing which group budget pays first on the Claude apps gateway

A developer behind a Claude apps gateway may belong to more than one group, which raises the question of whose pooled (shared) budget is charged first. The Claude Code 2.1.319 release of November 6, 2026 made that order configurable by adding two gateway settings. Their names are `admin.pooled_conflict_rule` and `admin.pooled_priority_order`.